The MCP Scientific Computing Interest Group is a community group of the Model Context Protocol (MCP). Its charter gives its group type as Interest Group, and its mission is to explore use cases for MCP in scientific and engineering workflows. The group collects those use cases from people who work in research and in industry, and its discussions may lead to the formation of working groups.